# Troubleshooting Claude Code cloud sessions

These entries apply to cloud sessions, the Claude Code sessions that run on cloud infrastructure with code from a GitHub repository.

**The project's dependencies or database are not set up.**
Claude prepares the cloud environment by running the setup commands defined in your repository's configuration. Those commands cover installing dependencies, setting up databases and any other initialization the project requires. Check whether the missing step is among the setup commands you defined, and add it if it is not.

**Installing a package or fetching data does not work.**
Both actions need the network, and the cloud environment has restricted network access. The level of internet access is something you can configure, so check that the level allows what the task is trying to do.

**The task seems to be heading in the wrong direction.**
Once the environment is ready, Claude goes through the code, edits it, writes tests and runs commands to check the results. You do not have to wait for the end to respond. The web interface lets you monitor progress and provide guidance while the task is under way.

**You closed the page and worry that the task stopped.**
Cloud tasks are designed to run without active supervision. You pick a GitHub repository, describe the work, and Claude performs it in the cloud. From the moment Claude has started on the task, leaving the page entirely does not interrupt it, and Claude continues working.